**Long responses need resuming, refusals need retrying. One SDK setup for both?**

*Designing a report generator. I want Resumable Messages for the long outputs and the fallback middleware for refusals, all on the same calls.*

That combination isn't supported. Client-side fallback, the beta SDK middleware that retries a refused Messages API request on other models, is incompatible with Resumable Messages in two forms. It can't be combined with `resumption` turned on, and it can't be combined with the automatic resume in the SDK helpers. Check your design for both, since avoiding the `resumption` setting covers only the first. For the report calls, decide which matters more: resuming or the middleware's retries. Keep in mind that the middleware is set once on the client and applies to every request that client sends.